A litigator reviewing a lease dispute sees two arguments in the file: one side relied on what the other said, and one side knowingly gave up something it was entitled to. He wants each broken into provable parts. The element templates of the claim-chart skill, in the litigation-legal plugin of Anthropic's claude-for-legal repository, list both among the affirmative defenses. Equitable estoppel has four baseline elements, as the template words them: the defendant's conduct or representation, the plaintiff's reliance on it, a detrimental change in the plaintiff's position, and injustice if estoppel is not applied. Waiver has two: the existence of a known right, and voluntary relinquishment of that right, meaning intentional and with knowledge. He maps evidence to each element after confirming the wording against his jurisdiction's pattern jury instruction or statute, because the templates are not controlling law.